**Q: Deal terms for the merger-model skill: what's needed?**

Claude is told by the merger-model skill, in the investment-banking plugin of Anthropic's anthropics/financial-services repository, to collect six deal-term items in its first step:

- The offer price per share, or the premium to the current price
- The consideration mix, meaning % cash versus % stock
- New debt raised to fund the cash portion
- Expected synergies, both revenue and cost, with their phase-in timeline
- Transaction fees and financing costs
- The expected close date

These terms are gathered alongside separate input lists for the acquirer and the target company.